**Leaving `deploymentOrganizationUuid` unset**

`deploymentOrganizationUuid` is the Claude Desktop on 3P (third-party deployment) key whose UUID tags telemetry and holds users' local data. When it is unset, the app uses the organization of the Anthropic sign-in, where the connection has one. Without such a sign-in, local data is stored under a placeholder UUID that is shared with other unconfigured deployments. Telemetry in that case is tagged either with a value that the app derives from the connection settings or with the placeholder itself.